**The launcher knows which session it has, but not which files**

Right after a claim, a spawn script or `--on-work` handler for a self-hosted sandbox in Claude Managed Agents (beta) is missing something. The work item it claimed from the queue names the session by ID, yet the `metadata` holding the session's file references isn't part of it. Searching the work item for an S3 path or commit SHA finds nothing. The script must ask the API for the session itself, which returns `metadata`, and the endpoint for that is `GET /v1/sessions/{session_id}`.